Midway through long tutoring sessions, a language-learning app adds a quiz tool to the `tools` parameter of its Claude API requests. The developer sees that on exactly those turns nothing is read from the prompt cache, even though the lesson history is unchanged.

That result follows from where tools sit in the prompt. The `tools` parameter forms the very front of the prompt prefix, so editing it invalidates the entire cache. For this reason `tools` is normally fixed for a conversation's lifetime.

The app can declare the quiz tool in the first request and leave the list alone. If the tool should appear only later, the beta feature for mid-conversation tool changes adds and removes tools between turns while the cached prefix survives. It needs the beta header `inline-tools-2026-09-15` or `mid-conversation-tool-changes-2026-07-01` and a supported model, such as Claude Sonnet 5.5. Claude Sonnet 5 is not supported.